**Uploaded files and session-produced files in Claude Managed Agents**

Files in Claude Managed Agents fall into two groups with different lifetimes. Uploaded files, the ones you send through the Files API, are independent resources: you can delete them at any time, and they remain after a session is deleted. Session-produced files, the ones a session generated as output, are scoped to that session. Deleting the session deletes them as well.